**Questions and answers: where tool details live in `anthropic_beta_bedrock_agent`**

The `anthropic_beta_bedrock_agent` data source, part of the public beta Anthropic Terraform provider, retrieves a Managed Agents agent on Amazon Bedrock. These answers cover read-only attributes nested under its `tools` list.

*Where is the default for everything that one MCP server provides?*
It is in `tools.mcp_toolset.default_config`, the resolved default configuration for all tools from an MCP server. Two read-only attributes make it up: `enabled` (Boolean) and `permission_policy`.

*What does an entry in an MCP toolset's `configs` list contain?*
Each entry in `tools.mcp_toolset.configs` reports three read-only values. They are `name` (String), `enabled` (Boolean) and `permission_policy`, the permission policy for tool execution. Compared with `default_config`, the additional attribute is `name`.

*A custom tool shows no permission policy. What applies?*
The policy is `always_allow`. The attribute `tools.custom.permission_policy` can be absent when none was set, and an absent policy has that meaning.

*Which attribute shows the parameters that a custom tool accepts?*
That is `tools.custom.input_schema`, which holds the JSON Schema for the custom tool's input parameters.

*Is the input schema a nested block like `permission_policy`?*
No. The type of `tools.custom.input_schema` is String, whereas `permission_policy` has the type Attributes and a nested schema of its own.